`GET /v1/compliance/transparency_log/tile/{level}/{index}` reads one hash tile from the Access Transparency transparency log, a beta feature served through the Compliance API. The response has content type `application/octet-stream` and consists of concatenated 32-byte SHA-256 hashes, as the C2SP tlog-tiles specification defines. Clients built for tlog-tiles use hash tiles as the unit from which they compute proofs themselves.